There is no blocking way to call the Claude API with the `anthropic` crate, because Anthropic's beta Rust SDK is async only. A command-line tool that sends one request still needs an async entry point. Setting it up takes two Cargo commands, `cargo add anthropic` and `cargo add tokio --features macros,rt-multi-thread`. Declare the entry point as `async fn main() -> anthropic::Result<()>`, make your calls inside it, end the body with `Ok(())`, and place `#[tokio::main]` above it.